**Q: What does Anthropic's policy-monitor skill mean by privacy policy "drift"? Any examples?**

The skill, part of the privacy-legal plugin in anthropics/claude-for-legal, holds that policies drift from practice in one direction: "practice moves forward, policy stays behind."

It gives three examples. A privacy impact assessment (PIA) approves a new data category. A data processing agreement (DPA) is signed with a subprocessor that is not listed anywhere. A triage result marks a new use case as conditional on a disclosure that the policy doesn't yet make. Months later, as the skill tells it, someone reads the policy and it doesn't reflect what actually happens. Catching that drift before it becomes a problem is the skill's stated purpose.